**Putting last year's checklist to use**

Aiko, a consultant helping a client through a SOC 2 audit, already has a checklist and a spreadsheet that maps each control to its supporting documents. Both live on her desktop, apart from the client's audit files, and she had been thinking of them as her private notes.

They belong in the audit folder. When an existing control matrix (that kind of mapping spreadsheet), audit checklist or framework mapping is included in the folder, Claude Cowork uses it to categorize documents more accurately.

Aiko copies both files into the audit folder, starts a new task in Claude Desktop, and gives Claude access to the folder. Since Claude can read everything inside, including spreadsheets, PDFs and Word docs, it has her existing framework as a guide while it sorts the client's policies, contracts and evidence.